# Porting checklist: taking Claude's tool search tool to another platform or API

An application that relies on tool search, the server-side tool that lets Claude find and load deferred tool definitions on demand, should pass these checks before it moves.

**Check the platform.** The tool works through the Messages API, with every model, on these platforms:

- Claude API
- Amazon Bedrock
- Claude Platform on AWS
- Claude Models on Google Cloud (Anthropic managed)
- Claude Models on Google Cloud (Google managed)
- Microsoft Foundry

**Check the Bedrock entry point.** Amazon Bedrock (`bedrock-runtime`) has an extra condition. There, tool search is reachable through the InvokeModel API only. A client built on the Converse API has to switch to InvokeModel to use it.

**Check the product.** Managed Agents does not offer the tool search tool, so a Messages API design that depends on it does not carry over to Managed Agents.

**Check the request path.** Moving work into the Message Batches API does not force you to remove the tool, because batch requests can include it.

**Check the data-handling status.** For `/v1/messages` requests with the tool search tool, the status is as follows:

| Item | Status |
| --- | --- |
| Zero data retention | Eligible, with restrictions that apply to Covered Models |
| HIPAA | Not eligible |

Anthropic runs the tool on the server side. For each call, the tool definitions sent in the request are searched in memory, and nothing is kept once the response has been returned.